**Pilot's over. Won't everything unhook itself once the project is gone?**

*We trialed Enterprise Frontier Safeguards with our own bucket on Claude Models on Google Cloud (Anthropic managed). I assumed removing the project, or ending the subscription, detaches the workspaces for us.*

It doesn't. Enterprise Frontier Safeguards (EFS, in beta) leaves each workspace attached to its customer-owned bucket after either action. Retire the bucket first, in this order, or you can lose data:

1. Respond to open Safety Cases and wait until they close, then take every workspace off the bucket.
2. Send test requests with no sensitive data until no new objects arrive.
3. Stop pipelines that apply the setup file, wait for your Anthropic account team to confirm that Anthropic has stopped using the bucket, and remove Anthropic's grants.

Cancel or delete only after that.